The Claude Security plugin scans a codebase for vulnerabilities, and it is a different tool from two other review tools in Claude Code. The security guidance plugin reviews code as Claude writes it. Code Review reviews pull requests. The security guidance plugin and the Claude Security plugin have similar names, so check which one you mean: the first looks at code during writing, while the second runs a multi-agent scan when you ask for one.